**Q: What's the right way to hook an MCP server up to Claude Tag?**

Pick one of two methods. The first is to add the server as a connector. The second is to ship its configuration in a plugin, the package format that Claude Tag shares with Claude Code, in three steps:

1. Put the `.mcp.json` in the plugin, next to its `.claude-plugin/plugin.json`.
2. Attach the plugin, for example by adding it to a bundle.
3. Add the credential that the server needs.

A plain repository is not a third method. When Claude Tag clones a repository it has been granted, that repository's `.mcp.json` isn't loaded, so the file has to be inside an attached plugin to be used.